**Pilot Checklist: Accuracy Tests for a Claude Support Ticket Classifier**

Use this list while piloting Claude as a ticket router. Each item measures accuracy or consistency on a different kind of input, and each has its own threshold. Agree on the final numbers with your support team.

1. **All tickets.** Divide the tickets sent to the appropriate team or individual on the first try by the total number of tickets. This is routing accuracy. Industry benchmarks often aim for 90–95 percent, and the range can vary with how complex the support structure is.
2. **Standardized inputs.** Keep a set of standardized tickets and test the model with it periodically. The result is classification consistency, which matters for routing reliability. Aim for 95 percent or higher.
3. **Hard inputs.** Assemble unusual or complex tickets into an edge-case test set. The bar here is lower than for the full ticket stream: at least 80 percent routing accuracy.
4. **New ticket types.** Introduce ticket types that the router has not handled, then measure the time until accuracy on the new categories is satisfactory, for example more than 90 percent. This tests adaptation speed, meaning how quickly Claude adjusts to new categories or changing ticket patterns. Aim to get there within 50–100 sample tickets.
5. **Shortened inputs.** If minimizing token count is crucial, vary how much context you provide and record routing accuracy at each level. This prompt efficiency test targets at least 90 percent accuracy when Claude sees only the title of the ticket and a brief description.